An upgrade is due for the connection between Claude and a courier firm's dispatch server, but the firm already runs the maximum number of connecting pods, leaving no slot for an extra one during the rollout.

For a Helm install of the Claude Enterprise MCP tunnel stack that must run at the tunnel client limit, the fix is a strategy that stops an old pod first and starts its replacement afterward. It goes under the existing `gateway` key in `values.yaml`, and the change is then applied:

```yaml
gateway:
  strategy:
    type: RollingUpdate
    rollingUpdate: {maxSurge: 0, maxUnavailable: 1}
```

The replica count in the cluster matters before the firm commits. With one replica, this strategy leaves the cluster with no connection while the rollout runs. If the new pod can't connect, the connection stays down.